**One tool was refused, another got through**

Reading the logs of a ski resort's snow-report agent, a developer spots something odd. A `read` call on a folder outside the working directory went nowhere, yet a `bash` command listed that same folder a moment later. She files it as a bug.

The behavior is by design. In a self-hosted worker for Claude Managed Agents (beta), `AgentToolContext` holds the working directory and the path policy for tool calls. That confinement is a guardrail for the file tools alone: `read`, `write`, `edit`, `glob` and `grep`. It is not a sandbox.

Neither `allowed_roots` nor `read_only_roots` (TypeScript: `allowedRoots`, `readOnlyRoots`; Go: `AllowedRoots`, `ReadOnlyRoots`) constrains `bash`, so adjusting them will not change what she saw. With `EnvironmentWorker`, the `tools` factory (Go: `ToolsFunc`) sets which tools the worker answers, and she can return a list that omits `bash`.